**I found a spot where an old Final MCP proposal says one thing and the current specification says another. Should I send a PR to fix the proposal? And which one do I implement?**

Implement the specification and leave the proposal unedited. In the Model Context Protocol (MCP) process, a Final Specification Enhancement Proposal (SEP) is a frozen record of the design as it was accepted. Where the specification has diverged since then, the specification governs. If you see a problem, report it as an issue against the specification, not as an edit to the SEP.

Timing decides the venue. While a SEP has not yet reached Final, problems with it are raised on that SEP's pull request.